CLAUDE.md is the Claude Code feature for what Claude should know about your project. It fills a different need from an output style, which is a set of instructions that sets Claude's role, tone, and response format for a session. Project knowledge goes in CLAUDE.md, while preferences such as shorter responses or added explanations of each change are handled by an output style.